To find out which workspaces a particular service account belongs to, an organization administrator can ask the Claude API directly. Sending a GET request to `/v1/organizations/service_accounts/{service_account_id}/workspaces`, with the account's ID in the path, produces a paginated list of that account's workspace memberships. This operation is named List Workspaces For Service Account, and it sits among the beta organization endpoints in the Claude API reference. It needs an `org:admin` OAuth access token and rejects Admin API keys.